A lab director who has spent years working under biosafety levels asks how an AI developer deals with the most severe dangers as its models grow more capable. Anthropic's answer is the Responsible Scaling Policy, its voluntary framework for assessing and mitigating catastrophic risks as model capabilities advance. The framework is voluntary, and its subject is catastrophic risk, with both assessment and mitigation tied to advancing capability. Anthropic's Enterprise AI Transformation Guide for Life Sciences offers a comparison the director will recognize, describing the policy as "structurally similar to the biosafety levels that already govern lab work." The similarity claimed is one of structure. When she explains the policy to her bench scientists, she can start from the biosafety system they already use. The guide lists the policy among the resources that Anthropic says many life sciences customers have found useful.